**Automatically approve: safety review in Claude Cowork**

"Automatically approve" (Auto) lets Claude keep working on a Claude Cowork task without asking about every step. Claude reviews actions for safety, checking for things like data exfiltration or prompt injection, and automatically blocks what it determines to be unsafe. Connector tools set to "Always allow" are the exception, unless the connector marks them as destructive. After a block, Claude looks for a safer way to finish or pauses and asks. If blocks keep occurring, it switches back to asking permission for each step. The check can miss risky actions.